**Rules for an MCP progress token**

A progress token is the value that a Model Context Protocol (MCP) client puts in a request's `progressToken` field to ask for progress updates. Specification version 2026-07-28 sets two rules for it. The token MUST be a string or an integer, and it MUST be unique across all active requests. How the value is chosen is left to the client, which can use any means. A string token looks like this:

```json
"progressToken": "abc123"
```